If nothing forces your agent's tools onto infrastructure you control, let Anthropic carry the job of securing the sandbox by choosing a cloud environment, which is the recommended option in Claude Managed Agents (beta). Teams that do need the tools on their own infrastructure use a self-hosted sandbox instead. In that arrangement, isolating the sandbox and hardening it both fall to you rather than to Anthropic.